A task in a monorepo may need just a few directories, for example `packages/api/` and `packages/shared/` but not `packages/web/`. When Claude creates a worktree for such a task, the checkout can be limited to the directories the work requires. The Claude Code setting that produces these sparse worktrees is `worktree.sparsePaths`.